# Code review: totaling a Claude spend report in Python

The script below sums the CSV spend report that a Claude Team or Enterprise organization downloads from Analytics through "How much is Claude costing?" > "Export spend report". It is meant to give finance a figure to compare with the invoice.

```python
import csv

spend = tokens = calls = 0
with open("spend.csv") as f:
    for row in csv.DictReader(f):
        spend += float(row["total_gross_spend_usd"])
        tokens += int(row["total_completion_tokens"])
        calls += int(row["total_requests"])
print("spent", spend, "tokens", tokens, "calls", calls)
```

**Wrong spend column.** `total_gross_spend_usd` is the cost before any discounts or credits. The amount actually spent is `total_net_spend_usd`, which applies discounts, credits and negotiated rates.

**Tokens are half counted.** `total_completion_tokens` holds only what Claude generated, including extended thinking tokens. The input side (system prompts, conversation history, user messages, tool definitions and so on) is in `total_prompt_tokens`.

```python
        spend += float(row["total_net_spend_usd"])
        tokens += int(row["total_prompt_tokens"]) + int(row["total_completion_tokens"])
```

**The "calls" label is right.** `total_requests` counts individual API calls to Claude, one for each message sent that gets a response.

**State the period.** The export offers MTD, Last Month, Last 90 Days or Custom. Custom dates go back up to 90 days, and the latest available data is from yesterday.

**Allow a tolerance.** Exported spend reports, Analytics chat and the Analytics API should closely match the invoice, so avoid asserting exact equality. Don't cross-check against spend grouped by project tag, which may not match. If the script later moves to the cost and usage endpoints of the Analytics API export, the same choice returns, because they include both discounted price and list price.